`artifact_type` and `is_shared` identify the bucket for each row in the `data` array from the Claude API's Get Artifact Activity endpoint (`GET /v1/organizations/analytics/artifacts`). `artifact_type` is a string holding a canonical MIME type such as `text/markdown`, or `other`; Claude Code and Cowork artifacts report as `text/html`. `is_shared` is a boolean for whether the bucket's artifacts have ever been shared. Three numbers accompany those keys: `artifacts_created_count`, `distinct_user_count` and `published_artifacts_created_count`. The published count never exceeds `artifacts_created_count`.